**Can an out-of-memory kill bypass my blocking hook in Claude Code?**

*Q: I have a hook that blocks certain actions. If I set `CLAUDE_CODE_TOOL_MEMORY_CGROUP_EXCLUDE=none` so everything falls under the memory cap, could the kernel kill that hook and let the action slip through?*

The cap won't cause that. On Linux and WSL, Claude Code leaves permission-gating hooks, meaning hooks able to block an action or change its outcome, outside the `CLAUDE_CODE_TOOL_MEMORY_LIMIT` cap. Any MCP server that such a hook calls is left out too.

This rule holds whatever the exclude variable (v2.1.246 or later) lists, including `none`, which otherwise caps every process kind. Its purpose is exactly your scenario: the kernel killing a gating hook can't end up allowing the action it was blocking.